A startup founder whose team builds on Claude Platform through the Claude Console hears that plugin archives can be fetched by script and starts drafting a job to do it. Eligibility should be checked first. Anthropic's Plugins API, which includes the Download Plugin Version Archive endpoint (`GET /v1/organizations/plugins/{plugin_id}/versions/{version}/content`), is offered to Claude Enterprise organizations only. Claude Platform (Claude Console) organizations cannot use it, so the founder's Console organization is out.

A second exclusion applies to organizations that have HIPAA readiness enabled: the Plugins API is unavailable to them as well. An administrator planning to use it therefore confirms two things, that the organization is on Claude Enterprise and that HIPAA readiness is not enabled.